The high-resolution and standard image tiers differ in the point at which an image gets downscaled:

| Tier | Models | Long edge | Visual tokens |
| --- | --- | --- | --- |
| High-resolution | Claude Haiku 5.5 | 2,576 pixels | 4,784 |
| Standard | Claude Haiku 4.5 and earlier Haiku models | 1,568 pixels | 1,568 |

An image above either limit of its tier is downscaled. Large images can therefore cost more tokens on Claude Haiku 5.5: one measuring 2,000 by 1,500 pixels takes about 2.5 times the visual tokens that it takes on Claude Haiku 4.5.